**Artifact retention is set, so why are old Cowork transcripts still returned?**

*I figured Cowork makes files, files are artifacts, and that setting would govern it. Sessions older than our artifact period still come back from the Compliance API.*

That setting doesn't reach them. Cowork in Claude Desktop produces local sessions (sessions on a user's machine), and for those only a finite custom period set for chats or for all data counts. Periods set for projects or artifacts have no effect on local sessions, so without a chats or all-data period, the default of 6 years from capture holds (30 days with HIPAA readiness enabled).

The periods live in claude.ai: open **Organization settings**, then the **Data and privacy** page. Compliance API session endpoints are available only to Claude Enterprise organizations.